**Read tools of the commerce-agents merchant-mcp-server**

merchant-mcp-server in Anthropic's anthropics/commerce-agents repository serves ten read tools to the hosted merchant agent. Six of them also record something:

- `get_business_snapshot` and `query_metrics` record the values that `present_metrics` resolves.
- `get_campaign_performance` records campaign provenance.
- `search_listings` records listing provenance.
- `get_listing` records provenance and the full-record read that an edit needs.
- `get_pending_changes` records change provenance.

The remaining four, listed simply as reads, are `get_inventory_alerts`, `get_order_issues`, `get_pricing_context` and `recall_memories`.